`agentpolicy grow` is the reviewer service of the openshell-policy reference in `anthropics/claude-quickstarts`. It runs on the sandbox host and decides each pending proposal, a proposal being a sandboxed agent's request for a network rule. It serves the Discover phase, in which proposals are on in staging. An optional judgement step uses the reviewer agent, which is a Claude Managed Agents session that has no worker and one custom tool, named `decide`.